**Claude Opus 5 as coordinator of subagents**

Claude Opus 5 is good at directing teams of subagents, the additional agents to which it delegates work. It makes effective use of writer-verifier patterns, in which one agent produces work and another checks it, and there are few cases of agents overwriting each other's output. One caution applies: cost-sensitive workloads should cap delegation.